**Q: I built a read-aloud Stop hook for Claude Code that parses the transcript file, but the final reply is sometimes missing. Isn't the transcript the right place to look?**

Not for the turn that just ended. The file at `transcript_path` isn't guaranteed to include the final message at Stop time on all versions. Use the `last_assistant_message` input field, which holds the text content of Claude's final response and needs no transcript parsing. Read-aloud hooks, notification hooks, and any other hook that acts on the just-completed turn should take the text from there. In a command hook, the JSON arrives on stdin:

```bash
#!/bin/bash
INPUT=$(cat)
MESSAGE=$(echo "$INPUT" | jq -r '.last_assistant_message')
```

Pass `$MESSAGE` to your speech or notification step.